**Plan availability of the new Claude in Chrome side panel**

The new Claude in Chrome side panel, which opens as a Claude Cowork session, was available on three plans when Anthropic announced it: Ultra, Max, and Team. At that time it was still rolling out to the Pro plan. Enterprise plans were handled differently, starting with Claude in Chrome turned off until an admin switches it on.